A backend developer at a logistics company wants to see what an AI security review says about one specific pull request, and she needs the exact command to type. The SAST (Static Application Security Testing) Evaluation Tool in the GitHub repository anthropics/claude-code-security-review runs on a single PR like this:

```bash
python -m claudecode.evals.run_eval example/repo#123 --verbose
```

Here `example/repo#123` is a placeholder. It is the PR specification, a required positional argument in the format `owner/repo#pr_number`. She replaces `example` with the repository's owner, `repo` with its name, and `123` with her pull request's number. Because the argument is positional, it takes no flag in front of it, and because it is required, it cannot be left out. The `--verbose` option turns on verbose logging so that she can see detailed progress.